**What to improve first when tool use disappoints**

If a tool in your Claude API application gets picked at the wrong moment or receives poor inputs, start with the text that explains it. No other factor counts more for tool performance than how detailed that text is. Spell out the tool's function, the situations that call for it and those that don't, the meaning and effect of every parameter, and any caveats or limitations that matter. All of this goes in the `description` field of the tool definition, inside the request's `tools` parameter.